**Reviewing computer use results**

Computer use lets Claude control a desktop and, in a testing task, ends with documented results and a summary report of what passed or failed. After a run, review Claude's findings and verify important results manually. If Claude reports, for example, that an autocomplete dropdown appears in the wrong location after backspace is pressed and that result is important, confirm it yourself in the application.